Before approving plugins for technicians' laptops, an elevator maintenance firm's engineer greps each archive for the word "hook" and passes everything else. That search covers one of seven cases.

The Plugins API for Claude Enterprise reports `reach: privileged` for a version that is not `remote` and has any of these:

- a hook of any type
- a monitor
- an LSP server
- a workflow
- settings applied to the member's app
- tools pre-approved through `allowed-tools` frontmatter
- shell-command syntax in a skill or command

It does the same when the server could not rule one out. Whichever of these runs or takes effect does so where the member's session runs, and that can be the technician's own laptop. Some can still send data elsewhere, as a hook that posts to a URL does.